**Less context switching for Paycor users in Claude**

Moving back and forth between applications is known as context switching, and cutting it down is the first benefit named on a Paycor listing in the Claude marketplace. By that listing's account, time is saved because Claude gives direct access to workforce information and to guidance on Paycor processes. Users can also pull information that they are authorized to see and have workforce trends or reporting insights summarized. These claims describe the Paycor WISE Assistant plugin.